**Keeping Claude's tool calls restrained**

A developer may want Claude to have tools available without being pushed toward calling them. In the Claude API, a model such as Claude Opus 5.6 chooses on each turn between a tool call and a direct answer when `tool_choice` is left at `{"type": "auto"}`, and prompt wording can hold that choice on the conservative side. The sentence that does this is `"Use your judgment about whether to call a tool or respond directly."`, placed in the system prompt.